**Decision guide: matching a task to an Adobe for Claude capability**

Adobe for Claude is Adobe's plugin for working with Adobe tools in a Claude conversation. Four of its key capabilities can be told apart by what a person starts with and what has to change.

| Starting point | Capability | What it covers |
|---|---|---|
| A need for a new piece | Create and customize designs | Templates for marketing materials, proposals, invitations, and more |
| One photo or many | Edit photos individually or in bulk | Color, lighting, backgrounds, straightening, expanding, cropping |
| A design to share or a document to revise | Create, review, and refine PDFs | Pages, content, redaction, annotations |
| An image bound for another format | Adapt assets for different channels | Resizing and cropping |

**Choose design customization** when the text, images, or colors of a template need to change. Text can be personalized, images replaced and resized, and the design refined in a live editor.

**Photo editing fits** when the picture itself needs work. Adobe for Claude adjusts color and lighting, blurs or removes backgrounds, straightens images, and expands or crops photos.

**The PDF capability applies** when a design should become a shareable PDF or a document needs revision. It organizes pages, edits content, redacts sensitive information, and adds annotations. Review takes place in an interactive viewer.

**Channel adaptation is the match** when an image must suit social platforms or other formats. It is resized and cropped, and the finished asset can then be downloaded and shared.

Cropping appears under both photo editing and channel adaptation, and image resizing under both design customization and channel adaptation.